**Q: New to Claude Code here. I found `enabledMcpServers` in `~/.claude.json`. Do I need to list every MCP server there before it will run?**

No, that list has a narrow job. `enabledMcpServers` is an opt-in list for built-in Model Context Protocol (MCP) servers that default to off, and `computer-use` is an example. It is one of the two lists where Claude Code records, per project, the servers you toggle in the `/mcp` panel.

Servers you configured yourself, plugin servers, and built-in servers that default to on belong to the opt-out list, `disabledMcpServers`. Claude Code ignores a regular server added to `enabledMcpServers`.